Teams that want their own key, in place of the Anthropic-managed key, for the beta Enterprise Frontier Safeguards on Claude Models on Google Cloud (Anthropic managed) end up with two separate keys. The first is made together with the storage bucket and belongs to the bucket, so don't reuse it. The second is generated in Google Cloud KMS and then registered with Anthropic in the Claude Console under **Encryption keys**. This second one is called the customer-managed key.